**`/v1/organizations/`, `/v1/user_profiles` and `/v1/compliance/` on Google Cloud**

These three prefixes mark the organization-level routes, the user profile routes and the routes under `/v1/compliance/`. On Claude Models on Google Cloud (Anthropic managed), none of them needs a workspace ID. They are reached through a base URL that names the project and the location only, with the fixed word `claudeOrganization` filling the spot that `workspaces/{workspace}` holds in the workspace-scoped URL:

```text
https://claude.googleapis.com/v1/projects/{project}/locations/global/claudeOrganization/invoke
```